An artifact published by Claude Cowork differs from a document, which is only a snapshot. When the artifact reads the actuals through a connector, Cowork's direct link to a team's system, it becomes a link that shows the latest numbers every time someone opens it. Each person who opens the artifact connects their own account. A prompt for this:

```
Publish that variance analysis as an artifact for leadership. Have it read the actuals through a connector so it shows the latest numbers each time it opens.
```